**`withLock(lock, key, fn)`**

`withLock` is the Redis-style lock skeleton in the Zoom plugin's distributed meeting fallback reference. It tries to acquire `key` with a time to live (TTL) of 10,000 ms. If the lock is not obtained, it returns and `fn` does not run. If it is obtained, `fn` runs and the lock is released in a `finally` block.

```ts
export async function withLock(lock: { acquire: (k: string, ttlMs: number) => Promise<boolean>; release: (k: string) => Promise<void> }, key: string, fn: () => Promise<void>) {
  const got = await lock.acquire(key, 10_000);
  if (!got) return;
  try {
    await fn();
  } finally {
    await lock.release(key);
  }
}
```